Take a session created three days ago that the daily risk detection check in self-hosted Claude Managed Agents rates at the top level. It gets a flag and, if email is set up, appears in the email that follows the check. It doesn't count toward automatically pausing the agent, since that requires creation within the last 24 hours. This top level is called **High risk**. Had the session been rated **Medium risk**, it would have received the flag with no email.